A new session ID, instead of an in-place continuation, is what you always get when a Claude Code background launch with `--bg` identifies the old conversation through `--continue`, through `--resume` with no value, or through `--resume` with a name or file path. Each of these starts a copy. Continuing under the same ID is possible only with the full session ID, on Claude Code v2.1.257 or later. Agent view, where such sessions appear, is a research preview. When a copy is the goal and the explanatory `note:` line is unwanted, add `--fork-session`.